Adding a new file such as `/preferences/formatting.md` to a Claude Managed Agents memory store, the public-beta set of text documents kept across sessions, takes three inputs: the store's ID, the path where the file will live, and its content. The store ID goes first as a positional argument, and the path is what addresses the operation. The Python SDK method is `memories.create`:

```python
client.beta.memory_stores.memories.create(
    store.id, path="/preferences/formatting.md", content="Always use tabs, not spaces."
)
```